Worker deployment is a choice you make when setting up Claude Managed Agents self-hosted sandboxes (beta). The worker is the process on your infrastructure that claims sessions from a `self_hosted` environment's queue and runs their tool calls. You pick a deployment pattern for it. An always-on worker is one example, and workers triggered from webhooks are another. A session stays queued, and does not fail, while no worker is connected.